A warehouse developer named Tomasz sees only "Session ended with an error" in his logs and wants to know why his stock-lookup agent failed. In the Claude Agent SDK, the reason shows up on the result message that `query()` yields: its `subtype` field holds a value such as `error_during_execution`. He has to read that field inside the message loop, because a single-shot `query()` raises right after yielding the error result. In Python:

```python
import asyncio
from claude_agent_sdk import query, ClaudeAgentOptions, ResultMessage


async def main():
    try:
        async for message in query(
            prompt="Check stock levels for bin A7",
            options=ClaudeAgentOptions(),
        ):
            if isinstance(message, ResultMessage):
                if message.subtype == "success":
                    print(message.result)
                else:
                    print(f"Run failed: {message.subtype}")
    except Exception as error:
        print(f"Session ended with an error: {error}")


asyncio.run(main())
```

TypeScript code checks `message.subtype` on messages whose `type` is `"result"`.